Leo, a student on a new laptop, opens the terminal built into his code editor and runs `claude`. He expects the editor add-on to appear by itself, as a classmate said it would, but nothing gets installed.

Claude Code 2.1.318 changed this. Claude Code no longer installs or updates the IDE extension when it is started in an IDE terminal. Leo has two ways to get it. He can open a terminal outside the editor, start Claude Code there and run:

```
/ide
```

Or he can use his editor's extensions view. Both routes apply to later updates of the extension too, since starting Claude Code in the IDE terminal no longer updates it.